A workspace that uses the customer's own Amazon S3 or Google Cloud Storage bucket is using customer-owned storage, an option of Anthropic's Enterprise Frontier Safeguards, abbreviated EFS. Anyone looking for the terms that apply should turn to their agreement with Anthropic, such as the Commercial Terms of Service, the Service Specific Terms, and the Internal use only terms, because the beta is made available under that agreement.